# Decision guide: changing which workspaces a Claude API federation rule covers

A `FederationRule` in the Claude API binds an external OIDC identity to Anthropic. When its match conditions pass, it mints an OAuth access token for its target, and that token is scoped to one workspace where the rule is enabled. A rule enabled in more than one workspace leaves the choice to the caller at exchange time. The right way to change enablement depends on the rule's current state and on the coverage you want.

| Situation | What to use |
|---|---|
| The rule is enabled for one workspace and should move to another | Send `workspace_id` to `POST /v1/organizations/federation_rules/{federation_rule_id}`. The earlier enablement is removed. |
| The rule is enabled for several workspaces | Use the `/federation_rules/{federation_rule_id}/workspaces` sub-resource. Sending `workspace_id` returns 400 in this state. |
| The rule should work across the whole organization | Set `applies_to_all_workspaces` to true. Workspaces created later are covered too. |
| Organization-wide coverage should end | Set `applies_to_all_workspaces` to `false`. The API returns 400 if no workspace would remain enabled. A rule with only a legacy `workspace_id` binding continues to mint. |

Service account membership is the second thing to weigh. When a rule is enabled through `workspace_ids` or `applies_to_all_workspaces`, the target service account must be a member of the workspace that the token is scoped to. Membership in the default workspace is implicit. Rules that carry only the legacy `workspace_id` binding do not enforce this membership check.

Consider a rule that has worked so far on a legacy binding alone. After it is switched to `applies_to_all_workspaces`, its service account needs membership in each non-default workspace that callers intend to select.